Twelve months is the window for operational, conversational and contextual brand content, and older material may reflect outdated positioning. A flag therefore goes on any non-AUTHORITATIVE source past that age, AUTHORITATIVE being one of the labels applied to sources. Only a hunt for explicit brand documents, meaning style guides and brand books, justifies searching further back. The rule belongs to the discover-brand skill in the Brand Voice plugin, which Tribe AI built for Claude Cowork.